**One user message, two send requests**

A chat request to a Claude Managed Agents session can show two `anthropic.sessions.events.send` requests in its OpenTelemetry trace although the user wrote only once. The earlier one is the application passing the message to the session with `sessions.events.send`. The later one carries a custom tool's result through the same method. It comes from the Anthropic SDK component that also lists and streams the session's events and runs custom tools: the session tool runner.